Capping the output of an `ant` CLI list command usually calls for `--max-items`, since `--limit` on most of those commands only sets the page size. Some Claude Admin API lists work differently. For the member, invite, workspace, workspace-member and API-key lists of an Anthropic organization, the flag that caps results is `--limit` itself. Here it restricts the API key list to 10 results:

```bash
ant beta:organization:api-keys list --limit 10
```